**Trust domain and issuer URL**

The trust domain and the issuer URL do separate jobs when a SPIFFE workload federates with the Claude API through Workload Identity Federation. A trust domain such as `spiffe://prod.example.com` scopes the `sub` claim, which holds the workload's SPIFFE ID. An issuer URL such as `https://oidc-discovery.prod.example.com` is the place Anthropic fetches signing keys from in `discovery` mode. The two are independent, so no shared hostname is required.